Suppose an agent's system prompt needs a permanent change while a PHP application keeps starting Claude Managed Agents sessions. Under the recommended arrangement, that update is not the application's job. Application code only starts sessions with the agent ID it has stored, which is called the data plane. Creating and updating agents and environments is called the control plane, and it is owned by the `ant` CLI, which syncs version-controlled definition files through `ant apply`.